**I've been asked to look into Claude Enterprise's in-app surveys, and my worry is that they'll pop up while someone is halfway through something. When do people actually see them?**

The survey is timed for a natural break in a member's work, and it takes the form of a short card. What counts as a break depends on where the person is using Claude. In chat, the card shows up after a reply. In Cowork, it comes between tasks. In Claude Code, it appears once Claude has finished responding.

Admins also have a say in placement and timing, since they choose where a survey appears and when it runs.